**The Linear plugin and the Claude Tag Linear connector**

The Linear plugin, available from Anthropic's plugin marketplace, is the companion to Claude Tag's Linear connector. The two have different jobs. The connector holds Claude's credential and calls Linear's HTTP API, and the plugin supplies the knowledge of how to call that API. An admin who connects Linear to Claude Tag should pair the connector with this plugin.